The commerce-architecture skill of the commerce-builder Claude Code plugin says that prompt text alone must not be what enforces a cap or a permission in a commerce agent. Enforcement belongs in the executor or the backend. In anthropics/commerce-agents the executors are `ShoppingToolExecutor` and `MerchantToolExecutor`, through which every call runs, and the backends are the abstract classes `StorefrontBackend` and `MerchantBackend`, which a deployment implements to reach its systems.